A shipbuilder's engineering-tools group likes to run complete systems in its own data center. For its parts-lookup agents, it wants the records of agents and past sessions sitting next to its other databases, not just the command execution.

A self-hosted sandbox falls short of that, because it moves only the workspace where tools run. The matching option is self-hosted Claude Managed Agents, in which the group runs the whole Managed Agents service (a beta feature). Agents, sessions, and session history are then stored on the shipbuilder's infrastructure.

Storage moves, but by default each model request still sends the conversation history and tool results to Anthropic. Access is by request: the group contacts its Anthropic account team.